**Presumably the thinking text in Claude Managed Agents isn't streamed piece by piece but arrives whole in the final `agent.thinking` event, right?**

No, it doesn't arrive there either. With event deltas (beta) in Claude Managed Agents, the two previewable types work differently. A previewed `agent.message` gets an `event_start` and then `event_delta` events that hold fragments of text. A previewed `agent.thinking` gets only the `event_start`, which tells you that a thinking block has begun, and no `event_delta` events come after it. The buffered `agent.thinking` event that concludes the preview is a progress signal and contains no thinking content. You can use the pair to show that thinking is under way, but neither event gives you the thinking text.